**A schema is a schema, surely. If my custom scratchpad tool does what Anthropic's `memory` tool does, Claude should handle both equally well in the Claude API?**

The function may match, but the results favor Anthropic's version because its schema is trained-in. Claude has been optimized on thousands of successful trajectories that use those exact tool signatures. Compared with a custom tool doing the same job, it calls them more reliably and recovers from errors more gracefully, since the schema is the interface it already expects.

This applies to the Anthropic-schema tools: `memory` for scratchpad memory, `bash` for shell commands, `text_editor` for file edits, and `computer` and `browser` for controlling a desktop or browser. Your application still executes each call and returns a `tool_result` block.